Amara runs developer infrastructure and has configured hooks so that separate working copies of a repository are created and removed her company's way. She worries that an engineer's own Claude Code plugin could take over that job.

The sec-default mod built into Claude Code prevents it. While managed settings hold a `WorktreeCreate` or `WorktreeRemove` hook, sec-default sends `vcs.isolate`, `vcs.list`, `vcs.status` and `vcs.release` past the user tier, the tier where personally installed plugins run. A person's plugin then cannot make, list, read or remove a working copy in place of the organization's hooks. The same holds when there is no policy to read.

Without such a hook, these four events pass, with one exception: a `vcs.status` with no `name` about a system other than Git asks past the user tier first.